The `type` in `tool_choice` is the decision point when parallel tool use (several tool calls in one response) is disabled in the Claude API. Alongside `disable_parallel_tool_use: true`, the types behave as follows:

- `auto`: at most one tool call, and a text-only answer is possible.
- `any` or `tool`: exactly one tool call.

The second option is limited to models with forced tool use. Other models return a 400 error for `any` and `tool`, so on them `auto` serves as the fallback.